**What does "offline access" actually buy me when people log in to my app with their Claude account?**

It lets your app keep its access after the sign-in is over. When a user signs in with Claude and approves offline access, Anthropic makes a sign-in connection: the record of a lasting link between your app and that user's Claude account. The connection is what allows your app to get new ID tokens later without another sign-in.

Skip offline access and the sign-in produces no connection at all. That suits an app that needs the user's details only at the moment of sign-in. Signing in with Claude is a Beta Service, so this behavior can change during the beta.